Outcomes give a Claude Managed Agents session a target result to reach. An outcome comes with a rubric, and the rubric is applied by a separate grader. The grader checks the agent's work against it, and the checking goes on until the target is met. Define an outcome when a session's work should be measured against a stated result.